`structuredContent` is one of two fields that a tool handler returns in the registration pattern of the mcp-builder Node/TypeScript guide, in Anthropic's `anthropics/skills` repository. It carries the output object itself, and the guide labels it the modern pattern for structured data. The other field, `content`, holds the same output as a text item made with `JSON.stringify`. The pattern is for v1 of the MCP (Model Context Protocol) TypeScript SDK, in projects that already depend on it.

```typescript
async ({ param }) => {
  const output = { result: `Processed: ${param}` };
  return {
    content: [{ type: "text", text: JSON.stringify(output) }],
    structuredContent: output // Modern pattern for structured data
  };
}
```